The `k12-lesson-differentiation` skill, from Anthropic's k12-teacher-skills repository, tells Claude to quote the academic standard verbatim exactly once. In every other place where a standard comes up, including prerequisite grounding and forward connections, it is referenced by its code plus a gist of ten words or fewer. The full standard text is never pasted in again. This instruction is one of the skill's density rules, which are hard requirements for every document it makes.